Timelines on the Model Context Protocol (MCP) Contributor Ladder are minimums. The 2-3 months of active participation listed for Member and the 6 months as Member listed for Maintainer mark the earliest point at which someone can advance. Advancement itself is discretionary, so serving the time does not guarantee the role. Any exception needs approval from the Core Maintainers, the project-wide technical leaders, and that approval comes with a written rationale.